# Pull request description: switch the monthly user cost export to `analytics.cost.list`

**What this does.** Our Claude Enterprise export (Python SDK) leaves the legacy `user_cost_report` for the cost endpoint of the beta Usage and Cost Analytics API, and gains a split by product.

Removed:

```python
rows = client.beta.organization.analytics.user_cost_report.list(
    starting_at="2026-09-01T00:00:00Z",
    ending_at="2026-10-01T00:00:00Z",
    limit=100,
)
for row in rows:
    if row.actor.type == "user_actor":
        print(f"{row.actor.user_id}: {row.amount}")
```

Added:

```python
rows = client.beta.organization.analytics.cost.list(
    starting_at="2026-09-01T00:00:00Z",
    ending_at="2026-10-01T00:00:00Z",
    actor_types=["user_actor"],
    group_by=["actor", "product"],
    limit=100,
)
for row in rows:
    actor = row.group.actor
    if actor is not None and actor.type == "user_actor":
        print(f"{actor.user_id} {row.group.product}: {row.cost.amount}")
```

**For reviewers.**

- Field paths moved. Dimensions sit in `group` and metrics in `cost` (or `usage` on the usage endpoint), so `row.actor` became `row.group.actor` and `row.amount` became `row.cost.amount`. The amount fields, the user `actor` fields and `data_refreshed_at` are as before.
- The product column will print `claude_tag` for Claude Tag, where the legacy reports used `claude-tag`. I updated the label lookup. A `products[]` filter would accept either spelling.

**Follow-ups, not in this change.**

- The single-team variant filters with `user_ids[]`. It needs `actor_ids[]`, passing the same tagged `user_...` IDs. Other filter and dimension names carry over.
- Adding `exclude_deleted_users` is valid here because we group by `actor`; without `group_by[]=actor` it returns a 400 error. It removes only users with `deleted: true` and leaves other identities and `actor: null` rows alone.
- The jobs on `usage_report` and `cost_report` assume oldest-first buckets, empty ones included. They must instead handle rows ranked by `order_by`, each with its own `starting_at` and `ending_at`.